An unrecognized `result.type` has a defined meaning for clients of Claude Managed Agents (beta): the workflow run ended some other way. A workflow run is an execution of a program that an agent wrote, and `result` arrives on its last event, `workflow_run.status_ended`. Error results add a second type one level down, as in `{"type": "error", "error": {"type": "timeout_error", "message": "..."}}`. An `error.type` that your code doesn't recognize should still be treated as an error.